Agent Skills on the API work with 20 Claude models, grouped here by family.

- Fable: `claude-fable-5-2`, `claude-fable-5-1`, `claude-fable-5`
- Mythos: `claude-mythos-5-2`, `claude-mythos-5-1`, `claude-mythos-5`, `claude-mythos-preview`
- Opus: `claude-opus-5-6`, `claude-opus-5-5`, `claude-opus-5`, `claude-opus-4-8`, `claude-opus-4-7`, `claude-opus-4-6`, `claude-opus-4-5-20251101`
- Sonnet: `claude-sonnet-5-6`, `claude-sonnet-5-5`, `claude-sonnet-5`, `claude-sonnet-4-6`
- Haiku: `claude-haiku-5-5`, `claude-haiku-4-5-20251001`

A Skill is a folder of instructions, scripts, and resources, and any request using one also needs the code execution tool.